**What does the Bitmovin connector for Claude actually do, and where do I find it?**

The Bitmovin connector is listed in the Claude marketplace at claude.com/marketplace/plugins/bitmovin-connector. It connects the Bitmovin platform to Claude so that player, observability, encoding, ads and more are reachable in one place. The listing's tagline reads "Connect Bitmovin to access player, observability, encoding, ads and more in one place", and the page carries an "Add to Claude" button. Bitmovin describes the result as "Your entire Bitmovin platform, now in Claude."